Some systems record sales order and fulfilment lines as negative numbers. The consolidated dataset contract of the claude-for-manufacturing plugin requires those lines to carry a positive `qty`, so a negatively signed line on `sales_orders` or on a fulfilment row is read as its absolute value. The change is not hidden: the row's `integrity_flags` column, which lists failed integrity checks by name, gains `sign_convention`. The original signed figure remains available in a separate column named `qty_verbatim`.